`inline_agents` is an optional setting on enabled `workflows` and enabled `subagents` within an agent's `multiagent` configuration in Claude Managed Agents (beta). Its value is `{type: "enabled"}`, the default, or `{type: "disabled"}`. Disabling it while `predefined_agents`, the list of agents named in advance, is empty returns a 400. This example disables it and supplies one listed agent:

```json
{
  "type": "multiagent_20261001",
  "subagents": {
    "type": "enabled",
    "predefined_agents": ["agent_abc123"],
    "inline_agents": { "type": "disabled" }
  }
}
```